**Asking a photo when and where it was taken**

Lena is writing a hiking journal app. She sends trail photos to Claude through the Claude API with the prompt "Use the date and location stored in this file to title the entry." The replies talk about the scenery and never give the stored values.

Image metadata, the information saved in a file alongside the picture itself, does not reach Claude. Claude neither receives it nor parses it, so rewording the prompt cannot bring it out.

The fix belongs in Lena's app. Her code reads the date and location from the file and sends them as a `text` content block in the same `user` message as the `image` block. Claude works best when images come before text, so she places the photo first and follows it with those details and her titling request.